After a long research session with several Claude Code helpers, Nadia, a graduate student, looks under `~/.claude` and finds one folder gone and another still there. Both belong to agent teams, the experimental Claude Code feature enabled with `CLAUDE_CODE_EXPERIMENTAL_AGENT_TEAMS=1`, where a lead session coordinates teammates.

Claude Code stores each team locally under a name built from `session-` plus the first eight characters of the session ID. Two locations use that name:

```text
~/.claude/teams/{team-name}/config.json
~/.claude/tasks/{team-name}/
```

The first is the team config, and Claude Code removes its directory when the lead's session exits normally. The second is the task list, which stays on disk after the session ends. To change how long Claude Code keeps the task list directory, Nadia sets `cleanupPeriodDays`.